Helping users avoid common pitfalls in Pixeltable is the stated reason that two specialist agents encode best practices and anti-patterns specific to that framework, according to a Claude marketplace listing. Those agents are the Pipeline Architect and the Debugger, and both come with the Pixeltable plugin, which supports building multimodal AI applications on Pixeltable's declarative table framework.